# Timeline: deny rules across a Claude Code Migration Kit run

The Claude Code Migration Kit (anthropics/code-migration-kit-with-claude-code on GitHub) organizes a language migration into six steps driven by numbered prompts. Its deny rules, permission rules that keep agents from running certain git, compiler and test commands, are tied to particular points in that sequence.

**Before prompt 03.** The human puts the kit's template in place in the repository being migrated:

```
cp templates/settings.json <target repo>/.claude/settings.json
```

**Step 2.** The pilot runs. It is the reason for the deadline above, since it needs the denies in force.

**Step 3.** The rules remain active while agents in the translation loop produce drafts.

**Each batch boundary.** Work is committed to git here. The orchestrating session makes the commit, and loop agents do not.

**Step 4 (prompt 05).** The deny rules are still on through this step, and the compiler now gets its turn. It is run once per round by a single survey-build script, and its errors come back as a machine queue.

**Step 6.** The test denies are re-activated for the fix loops. The logic matches the one used for the compiler: fixer agents read failure evidence and work read-only from it, while re-running the tests is left to the build daemon alone.

The span to remember is that the deny rules go in before prompt 03 and stay active through prompt 05, and that the test rules return for Step 6.